**Quick one from a QA lead: for a Zoom Probe SDK app, who should track browser support, and how often should we revisit it?**

Your own team should track it, with a quarterly update. The Probe SDK validation notes in the partner-built Zoom plugin for Claude (repository anthropics/knowledge-work-plugins) put it this way: "Keep browser matrix in your own QA docs and update quarterly." The advice is one of three recommendations in those notes, which were validated against the `zoom/probesdk-web` sample. The other two are to use an adapter layer for diagnostic report fields and to normalize renderer options through a shared utility in your app.